**Q: What are my options for getting a human into the loop with the Claude Agent SDK? I'd like the lay of the land before I build anything.**

Start with the two pieces that cover most approval and clarification scenarios. The `canUseTool` callback receives tool calls that the permission flow hasn't already approved or denied, so a user can decide on them. The `AskUserQuestion` tool is how Claude asks clarifying questions, and its calls come through that same callback.

The SDK offers two other ways to get user input. Streaming input suits interrupting Claude mid-task, adding context it hasn't asked for, and chat follow-ups during long operations. Custom tools suit forms, wizards, external approval systems and interactions specific to your domain.